# Troubleshooting: rejected or missing tools in Managed Agents on Amazon Bedrock

These entries apply to agents created with the beta endpoint `POST /anthropic/v1/agents` on Amazon Bedrock.

**The request returns a 400 error and the tool configuration mentions web tools.**
Search the `tools` array for a `configs` entry naming `web_fetch` or `web_search`. Neither tool is supported on Amazon Bedrock, and naming one in `configs` causes the 400 error. Remove that entry.

**A generated `tools` array is very long.**
Count the entries. An agent can have a maximum of 256 tool configurations.

**The request sent `"tools": null`.**
Null is accepted and is read as an empty array, so the agent has no tool configurations from that request. Send the entries explicitly if the agent needs them.

**A thread has no memory tools.**
Check two conditions, both of which are required:

1. The `memory_toolset_20261030` entry of the agent that this thread runs enables the tool. In a multiagent session, where a coordinator spawns threads that run other agents, the entry that counts is the one on the thread's own agent.
2. The session has a `memory_store` resource.

**The thread can read memory but has no way to change it.**
The reading tools are `memory_list`, `memory_read` and `memory_search`. The writing tools are `memory_write`, `memory_str_replace`, `memory_append` and `memory_delete`, and they carry a third condition: a memory store must be attached `read_write`. If the three readers are offered and the four writers are absent, look at how the session's stores are attached, then confirm that the agent's entry has not set `enabled` to false for the writing tools.